**`releaseChannel` and older Claude Desktop versions**

`releaseChannel`, the key that selects the `stable` or `staggered` update channel, can cause trouble for Claude Desktop versions that predate it. Those versions may reject a Windows or Linux machine policy that names the key, and then turn off local settings. The risk includes Linux even though the key has no effect on updates there. Administrators of third-party (3P) deployments should account for older installs before adding the key to a machine policy.